`anthropic-version` is an optional request header, of type string, on the Claude API's beta Update User endpoint (`POST /v1/organizations/users/{user_id}`), which changes a member's organization role. Anthropic's example request for this endpoint includes the header with the value `2026-10-21`, written in curl as follows:

```bash
-H 'anthropic-version: 2026-10-21'
```